"No extra cost" is the default cost limit in the `/claude-api latency-optimize` workflow: total cost per task stays at or below today's. The default applies when the user hasn't answered the cost question. Under it, paid latency levers such as fast mode or hedged requests stay in the report. They are described with their price and labeled "above your cost limit", and the label notes that the limit is the default and not one the user chose.